A crossword publisher's puzzle-building agent gets a message every morning, so its developer was confident that the word lists and half-built grids in its workspace were safe. On day 32 the agent's workspace was empty.

In Claude Managed Agents (beta), the clock on sandbox state, meaning the files and installed tools in the agent's environment, starts when the sandbox is created and runs for 30 days. Daily activity does not extend that window. Once it closes, the sandbox state is unrecoverable, and a resumed session begins from a fresh sandbox. The conversation history is separate and lasts until the session is deleted.

The fix is to have the agent write important artifacts, here the finished grids and curated word lists, to outputs before the 30 days end. The publisher can note when each sandbox was created and ask for that save well ahead of day 30.